**Can I leave `example` values in my schema?**

*They're handy for readers. One on a string field went through, and one on an object blew up.*

Placement explains the difference. In Claude structured outputs, `example` returns a 400 error only when it sits on an object or next to `anyOf` or `$ref`. Anywhere else the API accepts it without enforcing it.

Several Pydantic keywords follow the same rule: `ge`, `gt`, `le`, `lt`, `multiple_of`, `max_digits`, and `decimal_places`. An accepted `le` or `decimal_places` therefore puts no limit on the value you get back, and that check belongs in your code. Remove these keywords from objects and from beside `anyOf` or `$ref`. Some rules differ on Claude 5.5 and earlier models.